Using Artifacts from Claude Code depends on a particular kind of sign-in, namely a claude.ai login. When that requirement is the obstacle, Claude Code reports it as an authentication error, in the same category as expired or revoked logins. The text to recognize on screen is `Artifacts need a claude.ai login`.